**Starting a turn or only observing one**

Some Python code begins a Claude Managed Agents turn, and some only reads what the session emits. Code that begins the turn opens the stream, sends its `user.message` with `client.beta.sessions.events.send(...)` inside the `with` block, and loops afterward; this ordering is called stream-first, and it matters because a stream delivers only events that occur after it opens. Code that merely reads uses standalone iteration, as below. Both rely on the same beta SDK method, `client.beta.sessions.events.stream`.

```python
with client.beta.sessions.events.stream(session_id=session.id) as stream:
    for event in stream:
        print(event.type)
```